`ccr_agent_proxy_rule_created`, `ccr_agent_proxy_rule_updated` and `ccr_agent_proxy_rule_deleted` are the Claude Compliance API activity types for Claude Code agent proxy rules, available from GET `/v1/compliance/activities`. A rule decides what happens to a session's outbound requests that match it. The update type needs careful reading: an update replaces everything that the rule matches and does. The host name patterns shown in a `ccr_agent_proxy_rule_updated` event are therefore the rule's complete set after the update.